The Greptile plugin's listing on the claude.com marketplace showed an install count of 56,611. Greptile is an AI-powered code review agent that integrates with GitHub and GitLab, and its plugin lets Claude Code users view and resolve Greptile's pull request review comments and run reviews on their working branch.